**License and status of anthropics/commerce-agents**

The `anthropics/commerce-agents` repository, which holds Claude Commerce Agents (a shopping agent for customers and a merchant agent for staff), carries the notice "Copyright 2026 Anthropic PBC" and is licensed under the Apache License 2.0. Anthropic describes it as a reference implementation. It is not maintained, and it does not accept contributions.